The volunteer who maintains a bird-sighting log for a local nature club wrote it in C#. She wants Claude to turn rough field notes into tidy entries, and she has started assembling web requests and JSON strings by hand.

Anthropic ships an official C# SDK for the Claude API, so that plumbing is unnecessary. One command, run against the .NET project, adds the package:

```bash
dotnet add package Anthropic
```

The package is called `Anthropic`, and so is the namespace that holds the client class, `AnthropicClient`. A single `using` line brings it into scope:

```csharp
using Anthropic;

AnthropicClient client = new();
```

That client object is what the log then uses to send requests to Claude. The request and response types for ordinary messages live in a second namespace, `Anthropic.Models.Messages`.